**Q: I listed three hosts in `allowedEgressHosts`, so Claude can't fetch pages from anywhere else in a Code session, right?**

No, that's not how Web Fetch works in Code sessions of Claude Desktop on third-party (3P). Each host you list becomes an allow rule for Claude Code's `WebFetch` tool, unless the entry is one for Web Fetch alone. The key doesn't block a fetch to a host that isn't on the list.

In two permission modes the user isn't prompted either. In Auto mode, which new Code sessions start in by default, and in bypass permissions mode, Claude Code doesn't ask before fetching from an unlisted host. To make every fetch need approval, set `WebFetch` to `"ask"` in `builtinToolPolicy`, which affects the Claude tab too.